Priya runs engineering at a small language school and wants a vocabulary tool that teachers can open without leaving their Zoom window. She needs to tell her two developers what they are building and how to divide the work.

The Zoom Apps architecture reference in the partner-built Zoom plugin, in Anthropic's knowledge-work-plugins GitHub repository, gives the shape. A Zoom App is a web application that runs inside the Zoom client's embedded browser, and it has two parts. The frontend is a web app loaded inside Zoom, written in HTML, CSS and JavaScript together with the `@zoom/appssdk` package. The backend is the school's own server, which handles OAuth, REST API calls and business logic. Priya can therefore give one developer the pages that appear inside Zoom and the other the server behind them.